Ravi, the finance lead at a community theater, wants to delegate a donor report to an AI and step away while the work gets done. His worry is practical: he isn't sure what to supply, how to word the request, or how to tell whether the result is right.

Anthropic's on-demand webinar "Cowork for Nonprofits" teaches this setup. Cowork is Claude that you can hand off work to, and it returns a finished output. The one-hour session shows how to set up a job that Cowork can finish on its own, in three parts: which files to give it, how to describe the deliverable, and how to check its work. Those parts match Ravi's three doubts in order, covering the inputs, the request and the review of what comes back.